**Q: Under `platformOverrides`, I assume I only list the extra `args` for Mac and they get merged with the main list. Right?**

No, nothing is merged. In a Claude Desktop on 3P `managedMcpServers` entry, `platformOverrides` holds per-operating-system values, and each one replaces the entry's whole value on that system. If you override a list such as `args` under `darwin` (macOS), write out every item, including those already in the main entry.

Rollout order matters too. A Claude Desktop version from before `platformOverrides` existed uses the entry's own values on every device. Since those hold the Windows paths in a mixed setup, update your macOS and Linux devices before you move their paths into the overrides.